**Which organizations can read connector requests by API**

Reading members' requests from claude.ai's connector directory through the Claude API depends on the type of organization. A Claude Enterprise organization qualifies, unless it has HIPAA readiness enabled. A Claude Platform organization, also known as a Claude Console organization, does not qualify. These limits come from the Connectors API, a beta feature, and they cover its List Connector Requests endpoint at `GET /v1/organizations/connector_requests`.